**Q: I've written plenty of grants, and I assume it's best to let reviewers infer how a project should be judged. Does the bio-research plugin's advice keep it subtle there?**

It does not. For grants, the Optimization Function Selection skill in Anthropic's bio-research plugin advises being explicit in the Broader Impact section. It asks for three things: name the evaluation framework outright, provide the two-axis assessment, and score your project on each axis with evidence. The two axes are the pair of metrics that a framework uses. In basic science, for example, they are how much was learned and how general or fundamental the object of study is. Implicit signaling through word choice is what the skill recommends for paper abstracts.